**Session details sent to the Claude API when Auto mode is off**

Folder paths, a user name and similar session details go to the Claude API with each request of certain Claude Desktop sessions, even when an administrator has set `autoModeEnabled` (the **Allow Auto mode** setting) to `false`. The cause is the Manual mode review: from Claude Desktop 19.28495.1, with the Claude API as inference provider, Claude tab sessions in **Manual** mode ask for a review of Claude's shell commands and of the sub-agents it starts. This extends to scheduled task runs and to chats with advanced file analysis on, and no Claude Desktop setting can switch it off.